**Planning lifecycle messaging or auditing a notification strategy**

Planning lifecycle messaging and auditing notification strategy are among the stated uses of one skill in the Knock plugin, a notification-building plugin in the Claude marketplace on claude.com. Its aim is the design of a product messaging system that works across channels, one that drives activation, engagement and retention and keeps fatigue under control. That skill goes by the name knock-product-messaging-strategy.